**Q: I'm writing eval cases for a debugging agent built on the Claude API. To be fair to the model, I paste in the failing test name and the relevant log line. Good idea?**

That makes the case too easy in the wrong way. When a task asks an agent to diagnose or fix something, the investigation is part of what you want to test. A prompt that already contains the log line, the failing test name or the file to look at measures whether the model can read a hint. It says little about whether the model can find one.

Write each prompt as the symptom a user would plausibly report, such as "checkout fails when I apply a coupon." Then let the agent fetch the logs, tests and files itself.